ipSAE is an interface-restricted pTM score computed from the PAE (predicted aligned error) matrix of a predicted complex, and higher values are better. The binder-gauntlet thresholds reference in anthropics/life-sciences, citing Dunbrack (bioRxiv 2025) and Overath et al. (bioRxiv 2025), reports that across 3,766 lab-tested designs AF3 ipSAE_min gave 1.4× the average precision of ipAE. It adds that the score is best combined with physics descriptors and that its performance varies by target.